Ninety days is the span that claude.ai Security posture applies when a person saves an attestation, the recorded statement of where an organization stands on a security control. The count starts from the save. It does not apply in every case, since the person can opt to save with no such date, and the attestation then carries none. The date that otherwise lands 90 days out is the attestation's end date.